**How wrapper scripts get tokens without the metadata endpoint in self-hosted Claude Code**

Wrapper scripts and lifecycle hooks live in the same container as the session, so cutting sessions off from the cloud metadata endpoint cuts them off as well. In a Claude Code self-hosted environment (Team and Enterprise public beta), they have two routes to credentials. One is a file-based web identity, for instance IAM Roles for Service Accounts (IRSA) on Amazon EKS. The other is calling your own token service through allowlisted egress and authenticating with the session JWT; if a self-hosted Agent Proxy is in place, that route requires a directly registering runner.